**Claude Mythos 5 and the move to bedrock-runtime**

A nonprofit's grant tracker has Claude Mythos 5 open foundation websites, click into open calls and read out the deadlines. It runs on the Claude API, and the team now wants the same agent on Amazon Bedrock (bedrock-runtime) without touching the model setting.

That setting has to change. The agent relies on the browser use tool (`browser_toolset_20260801`), through which Claude acts on webpages in a browser the application operates. On bedrock-runtime, the tool's Messages API model list contains Claude Mythos 5.2 and Claude Mythos 5.1, while Claude Mythos 5 is missing from it. To stay in the Mythos family there, the team selects 5.2 or 5.1.

The separate Amazon Bedrock listing differs: it includes Claude Mythos 5 and Mythos 5.1 but not Mythos 5.2. The Claude API lists all three.